**The `piiMask` setting in the Form Completion Assistant quick start**

`piiMask` is the Zoom Cobrowse SDK setting that the Zoom plugin's Form Completion Assistant quick start (Anthropic's knowledge-work-plugins repository) uses to hide sensitive form fields from support agents. It is given a `maskType` of `"custom_input"` and a `maskCssSelectors` value of `".pii-mask"`. Each sensitive input then receives the matching class, as the bank account field shows.

```javascript
piiMask: {
  maskType: "custom_input",
  maskCssSelectors: ".pii-mask"  // Hide sensitive fields
}
```

```html
<input name="accountNumber" class="pii-mask" placeholder="Bank Account Number">
```